**What the configuration interaction audit treats as in scope**

The Claude Security plugin for Claude Code includes an attack-surface-analysis skill whose third stage is a configuration interaction audit. The audit looks for combinations of runtime options, read from a config file or the CLI, that together weaken a security feature in a way the developer did not intend. Before it searches, it fixes its scope.

Step 2 tells Claude to list the target's security mechanisms: authentication, authorization, transport security and certificate verification, cryptographic parameter selection, sandboxes and privilege dropping, input validation and strictness modes, resource and rate limits, and audit logging. For each mechanism Claude writes down its enforcement points, meaning the code locations where the check actually executes, and the handlers or resources that the check guards. This inventory is the audit's definition of a "security-relevant feature." A feature qualifies because its enforcement point does; an option name that sounds like security does not qualify it.

Options follow the same principle. Claude classifies each one by where its internal variable is read, never by its name. An option counts as security-relevant when that variable can influence an enforcement point: it appears in a guard on the enforcement path, it gates initialization that the enforcement depends on, or it feeds data that the enforcement consumes. Options named debug, compat, legacy, performance or test often pass this test. Claude records a rationale for each option, along with the exclusions.

An interaction map then links two options only where the code links them. Five kinds of link count: a predicate that references both, a normalization write in which one option's value rewrites the other's, a read site of one that is reachable only under some value of the other, a shared enforcement point or protected resource, and a single logical setting that several sources can write through precedence.